**Troubleshooting notes: what to append to `messages` before the next request**

These entries cover manual tool loops that call `client.messages.stream(...)` in the Anthropic Python SDK for the Claude API. `response` denotes the result of `stream.get_final_message()`.

*The loop tries to build a tool result for a paused turn.* A `stop_reason` of `pause_turn` reports that a server-side tool reached its iteration limit. Append `{"role": "assistant", "content": response.content}` alone and re-send. No `tool_result` message belongs after it.

*A rejected call has no result.* On a `tool_use` turn, every `tool_use` block is answered with `{"type": "tool_result", "tool_use_id": block.id, "content": ...}`, and calls the client declined also carry `"is_error": True`. Gather them in a list, append the assistant turn, then append a single `{"role": "user", "content": tool_results}`.

*There is no id to answer after a `ValueError`.* With eager input streaming, where tool input streams unvalidated by the server, the SDK raises `ValueError` during iteration if the JSON cannot be parsed at all. The block was incomplete, so no `tool_use_id` exists. Append nothing and repeat the request, with a cap on consecutive failures:

```python
json_retries = 0
while True:
    try:
        with client.messages.stream(model="claude-opus-5-6", max_tokens=64000,
                                    tools=tools, messages=messages) as stream:
            for event in stream:
                pass
            response = stream.get_final_message()
        json_retries = 0
    except ValueError:
        json_retries += 1
        if json_retries > 2:
            raise
        continue
    # stop_reason checks and tool execution follow
```

The third failure in a row re-raises. A turn that streams successfully resets the counter.

*A rate limit or connection error escapes the retry block.* That behavior is expected. The `except ValueError` clause exists for unparseable tool JSON, and API errors are a different kind of exception that propagates past it. Catch classes such as `anthropic.RateLimitError` or `anthropic.APIConnectionError` separately if the application should handle them.